Before a release, the owner of a warehouse inventory chatbot wants hard numbers on how often trimming old lookups costs Claude Fable 5.1 its earlier reasoning. He has forty saved conversations to replay.

Preserved thinking is the check involved: a replayed `thinking` block must match the system prompt, tools and messages that came before it. Measuring breaks takes two things on every request in the test slice. One is the beta header:

```http
anthropic-beta: thinking-binding-controls-2026-08-01
```

The other is the behavior, set explicitly:

```json
"thinking": {"type": "adaptive", "block_binding": {"prefix_mismatch_behavior": "drop_block"}}
```

Together they turn enforcement on for each request and add the report to the response. Blocks that fail the check are removed and listed in the top-level `input_transformations` array as `thinking_dropped` entries. Sending only the header would not enforce anything.